`external_storage_in_workspace_policy` is an error code in the Claude API's beta External Storage endpoints, returned with HTTP status 400. External Storage is a bucket in an organization's own cloud account that has been registered through `/v1/organizations/external_storage`. The code means this storage can't be deleted while an Enterprise Frontier Safeguards workspace policy lists it as allowed storage. Its details object is `BetaExternalStorageInWorkspacePolicyErrorDetails`, which holds only the code:

```json
{"error_code": "external_storage_in_workspace_policy"}
```